**Which event names mark a change to Inference hooks exclusions?**

*I'm writing an alert rule and expected a hooks-specific event for exclusion edits. What should it match? Also, who's allowed to make those edits?*

Match role permission changes. In Claude Enterprise, edits to the list of roles excluded from Inference hooks (the allow-or-deny checks that your AI security server performs before Claude processes a request) appear in your organization's Activity Feed as:

```
rbac_role_permission_added
rbac_role_permission_removed
```

Changing exclusions requires identity management permission. The Activity Feed also records changes to the **Inspect** setting, which chooses between **Everyone except excluded roles** and **Only selected roles**, and changes to which roles are inspected.